A developer building a continuity checker for novelists chops each manuscript into small pieces and stitches the findings together, and contradictions between distant chapters slip through. He also assumes that only the most expensive model could hold a whole book.

All four latest models on Claude Platform have a context window of 1M tokens: Claude Fable 5.2, Claude Opus 5.6, Claude Sonnet 5.6 and Claude Haiku 5.5. On the current tokenizer that is roughly 555k words, so a 120,000-word novel fits in one request.

The four also share a max output of 128K tokens, which is the limit on the synchronous Messages API. The report on the manuscript must stay within that size.

Since both limits are identical across the lineup, the developer can drop the chopping and pick a model on reasoning needs, latency and price.